Multitenancy in self-hosted Claude Managed Agents means running one deployment per tenant, where every deployment has a database, a server API key and workers of its own. The same arrangement applies to trust levels. Trusted code and untrusted code go in different deployments, and so do workers with access to systems that only some callers may use. Set up each trust level's deployment the way you would set up a tenant's.